Whether to accept lower-confidence sources in a launch review is a lawyer's decision, so Claude is told to offer choices when a research tool returns little. After giving the result count and the tool's name, it can propose a broader query, a different research tool, a web search, or flagging the point as unverified and stopping. Choosing the web means results carry the tag `[web search — verify]` and should be checked with the issuing authority before reliance. These four options come from the launch-review skill of the product-legal plugin in Anthropic's claude-for-legal repository.